Andy Fang, asked by Boris Cherny what DoorDash had learned from experimenting with AI-driven development, named team size first. The DoorDash co-founder said on "Office Hours with Boris Cherny" that smaller teams are "a great accelerant." His reasoning was that each person can own a thing or a couple of different domains, so people do not have to coordinate as much with each other or worry about accidentally stepping on a colleague's toes.